**Seat limit and Claude invite links**

The seat limit blocks automatic joining through a Claude organization's invite link once the organization has reached it. People who use the link at that point aren't added. They see a message saying their request was sent to their admin, and an admin can approve the request once a seat is free. Self-serve Enterprise plans are unaffected, because they have no seat limit once the plan is purchased.